A prospect uploads both a quarterly PDF statement and a spreadsheet export, and a junior associate suspects the same brokerage account appears in each. He wonders who catches that, since each document is being read by a separate helper.

The prospect-intake skill of Anthropic's Claude for Financial Advisors plugin keeps that job with the main Claude session. Its `statement-extract` subagents, the helpers that each read one file, see only their own document. A subagent cannot tell that an account in file 3 is the same account as one in file 7. For that reason the skill leaves two tasks to the main session: detecting duplicates across the whole set of files, and assembling the single consolidated view from the subagents' records. The associate's overlapping brokerage account is compared at that stage, and accounts that appear duplicated across files are flagged as a data-quality problem.